Adding your own tool to a self-hosted worker in Claude Managed Agents (beta) means building one list that holds the built-in toolset plus your implementation. In Python, unpack the built-ins and append the tool, here `get_order_status`:

```python
from anthropic.lib.tools.agent_toolset import beta_agent_toolset_20260401

EnvironmentWorker(
    client,
    environment_id=environment_id,
    environment_key=environment_key,
    workdir="/workspace",
    tools=lambda env: [*beta_agent_toolset_20260401(env), get_order_status],
)
```

The lambda that produces the list is a factory. `EnvironmentWorker`, which exists in the Python, TypeScript and Go SDKs only, receives it through `tools`, or through `ToolsFunc` in Go.